At a local newsroom, fact-checking jobs started last week are still running, yet every new job is refused with a 400 error. The lead agent's tool list looks clean. A helper agent that it relies on has a custom tool called `ant__archive_search`.

Claude Managed Agents (beta, header `managed-agents-2026-04-01`) refuses a new session when a custom tool, meaning an operation the developer defined, has a name starting with `ant__` in any of these places:

- the session's agent, after any overrides
- an agent in the `predefined_agents` list of `subagents`
- an agent in the `predefined_agents` list of `workflows`

The list is spelled `predefinedAgents` in Java and PHP and `PredefinedAgents` in C# and Go. Existing sessions aren't affected, which explains last week's jobs. The fix is an update to the helper agent that sends `tools` with the tool renamed or removed.